**`inference_hooks_request_denied` and `inference_hooks_request_failed_open`**

`inference_hooks_request_denied` and `inference_hooks_request_failed_open` are per-request activity types in the Claude Compliance API, listed through `GET /v1/compliance/activities`. The first means that Inference hooks inspection denied a request and the request was blocked. The second means that a request went ahead with no inspection, because a verdict could not be obtained and the organization's Inference hooks configuration is set to fail open.

```
GET /v1/compliance/activities?activity_types[]=inference_hooks_request_denied
```